**Q: Our team is shifting to Google Cloud. Can we move our Enterprise Frontier Safeguards storage from Amazon S3 to a Google Cloud Storage bucket on our own?**

Talk to your Anthropic account team about it. Anthropic limits the number of buckets for customer-owned storage in Enterprise Frontier Safeguards (EFS, in beta), so a move from Amazon S3 to Google Cloud Storage goes through them. The steps for changing buckets yourself, where you create and connect a new bucket and then select it in each workspace, are for moving to another S3 bucket.

A broader rule applies on Claude Platform on AWS: ask your Anthropic account team before you change your bucket at all, even when the new bucket is also in S3.